Claude account deletion triggers no notification to apps that use Sign in with Claude (beta). Anthropic doesn't tell your app that the user has removed their Claude account. From that point on, the person can no longer sign in to your product with Claude. What happens to their account on your side is your decision as the developer.